**Default assumptions in tunnel compromise commands**

`values.yaml` and the name `mcp-tunnel` are what Helm commands use in the Claude Enterprise MCP tunnel compromise response, unless a step says otherwise. Docker Compose commands run in the install's deployment directory. An install with another install name substitutes it for `mcp-tunnel` in each of its steps and commands, including on linked pages. Argo CD and `kubectl apply` installs, Kustomize included, follow the Helm instructions wherever their tool has none of its own.